Ravi, an IT administrator, finds a log entry saying that a designer's connection to an outside app was revoked. The designer insists she revoked nothing; she only clicked "approve" for that app a second time.

Both accounts can be true. In the Claude API's compliance activity feed (`GET /v1/compliance/activities`), a `platform_oauth_connection_revoked` activity records the end of an OAuth connection, which is the consent given to an OAuth app. Ravi should read its `reason` field. The value `"superseded"` means that a member's newer approval of the same app ended this connection. The record's `actor` is the member who gave that newer approval, which explains why the designer's action appears on a revocation she never requested directly.

```json
{
  "type": "platform_oauth_connection_revoked",
  "reason": "superseded"
}
```